**How GitHub shows that a person must act**

Someone may still need to approve a pull request, or to dismiss an earlier review from Claude. In either case the check is waiting on a human, and GitHub groups it with the pending checks under the label **Action required**. This display applies outside observe mode, a mode in which the check's title begins **(observe mode)**. The check that behaves this way is **Claude Approvals**.